**Tracing which files Claude opened**

A department head asks Ibrahim, the Microsoft 365 administrator at a catering group, which documents Claude read on her behalf last Tuesday. He was about to ask her to scroll back through old chats.

His organization's own log has the record. All Graph API calls made by Claude's Microsoft 365 connector are logged in the organization's Microsoft 365 audit log, which he can open through the M365 Compliance Center. Entries show the timestamp, the user, the operation performed, and the resource accessed, so he can look for her account on that date.

Retention matches the organization's Microsoft 365 audit policy, and that policy determines how far back Ibrahim can look. In addition, Anthropic logs authentication and tool execution events.